**Q: I assumed the export zip in Claude Desktop on 3P takes everything. Are there users whose data I should copy instead?**

The export doesn't take everything. As an administrator of Claude Desktop on third-party (3P), copy the user's data folders in these cases:

- The user needs live artifacts, or the comments on designs and slide decks. An export leaves both out.
- Projects and scheduled tasks use many folders. After an import, the user adds each folder again.
- On Windows, Code sessions or Code scheduled tasks use folders on a mapped network drive. An import leaves out those sessions and tasks.

Copying is available on devices configured from MDM or the Enterprise Admin Console. It needs the same platform, OS user name and home-directory path, and it replaces data on the new device.